**An inactive EFS feature on an active customer**

A customer in Enterprise Frontier Safeguards (EFS) on Claude Platform can have one feature turn `inactive` with no change to their overall status. For instance, `human_review_exemption` could read `inactive` on a user profile whose overall EFS status still reads `active`. A platform that needs to know whether a particular feature is usable checks that entry in `programs.efs.features` and doesn't rely only on `programs.efs.status`, which C# and Go name `Programs.Efs.Status`.